Control over keeping or discarding Claude's saved notes belongs to the developer, since those notes are stored client-side on the application's own infrastructure. A separate point concerns zero data retention, abbreviated ZDR: the feature is listed as eligible, although Covered Models are subject to restrictions. Both statements describe the memory tool, the Claude Platform feature through which Claude 4 and later models keep files between conversations.